**The three states of a spend limit increase request**

At any point, a spend limit increase request in the Claude API's beta organization endpoints is in one of three states. It is `"pending"`, `"approved"` or `"denied"`, each written as a lowercase string. Code that reads these requests therefore has three status values to handle, and the type that defines them is `BetaSpendLimitIncreaseRequestStatus`:

```
BetaSpendLimitIncreaseRequestStatus = "approved" or "denied" or "pending"
```